**How to put IFTTT to work from a Claude chat**

*Step 1: Add the integration.* Open claude.com/marketplace/plugins/ifttt, the Claude marketplace page whose tagline reads "Connect, control, and automate 1,000+ apps with IFTTT", and choose Add to Claude.

*Step 2: Ask in ordinary words.* The listing says simple natural language is how you make requests, typed straight into the chat. Its examples of what to delegate are repetitive tasks, syncing data between productivity apps, and controlling smart home devices.

*Step 3: Decide whether you want something done once or set up as an automation.* IFTTT's listing says Claude can execute tasks on demand and search your apps for information. It also says Claude can create or update Applets, IFTTT's automations, for you.

- A one-off request, such as asking Claude to change a smart home device or look something up in one of your apps, matches the two execution tools, `run_action` and `run_query`.
- A request for an automation matches the four Applet tools: `search_applets`, `get_applet`, `create_applet` and `enable_applet`.

*Step 4: Know what else is available.* Those six are part of a set of 14 tools. The remaining eight are `get_user_info`, `get_services`, `search_services`, `get_triggers`, `get_actions`, `get_queries`, `connect_service` and `geocode`.